**Q: Do I need to configure anything before `/run` or `/verify` in Claude Code can start my app? How would they even know how?**

No setup is required. These two bundled skills, which launch your app (`/run`) and confirm changes against it (`/verify`), infer how to start it. They use the project type (CLI, server, TUI or browser-driven) and whatever is in your README, `package.json` or `Makefile`.

The inference has limits. It gets unreliable when a project needs anything beyond a standard launch, for example a database, an env file, a graphical session or a multi-step build. For a project like that, use the bundled `/run-skill-generator` skill, which records the build and launch recipe for `/run` and `/verify` to follow.